Half the designs in a campaign can come back with empty image placeholders when every `POST /autofills` request goes to Canva right after the calendar is finished, because the product photos were not uploaded first. Preventing that means putting three steps between calendar and generation: a slot-by-slot inventory of each autofill field, uploads of any missing product images, and the owner's confirmation of all field values. Parallel generation follows, with each field already populated. Anthropic's canva-creator skill, in the small-business plugin, prescribes this sequence for Claude.